Path 3 of the `/matter-intake` conflicts gate, in the litigation-legal plugin of Anthropic's claude-for-legal repository, bypasses an unrun conflicts check and is allowed only if the user explicitly acknowledges the bypass. It records:

```yaml
conflicts:
  status: not-run               # preserved as-is
  override:
    by: [user name]
    date: [YYYY-MM-DD]
    rationale: [why conflicts were bypassed — permanent record; does not auto-expire]
```

The override appears in every `/portfolio-status`, `/matter` briefing and `/matter-update`. The skill never removes it. Only an explicit user edit to `_log.yaml`, after conflicts are actually cleared, takes it out.